Ingrid is writing the rollout email for web search at a market research agency and has drafted a paragraph telling forty analysts to log in with their own search accounts. The agency uses Claude Desktop on a third-party (3P) deployment.

That paragraph should go. The built-in web search server, activated by a `managedMcpServers` entry with the `server` value `websearch`, has no user sign-in. It differs here from the other two MCP servers bundled in Claude Desktop on 3P, Microsoft 365 and GitHub, where each user signs in from the app. For web search, the administrator supplies the search key with a helper script. Ingrid's work is on the configuration side: choose Brave, Tavily, Exa, or a search endpoint that the agency hosts, and provide the key through the script.